**What should I actually type to Claude after attaching my consulting case PDF? I never know how much to ask for in one go.**

Ask for three things. First, have Claude extract the case data into a spreadsheet model with formulas and frameworks. Second, have it tell you which questions deserve your focus. Third, set up the review that comes later. For example:

```
I'm practicing for consulting interviews. Using the case I've uploaded,
extract the data into a spreadsheet model with formulas and frameworks.
Then, tell me what questions I should focus on.

After I finish my analysis and write my recommendation, I'll share it for
feedback. Review it like a senior partner would: check my numbers, evaluate
my logic, and tell me specifically what needs improvement.
```

You then do the analysis yourself and return with your recommendation.